Midway through debugging, a site reliability engineer named Nikolai asks Claude to read a dashboard's console errors. Claude replies that it has no browser tools, though Nikolai believes that he set everything up.

In a Claude Code CLI session, those tools come from the Claude in Chrome integration and are named `mcp__claude-in-chrome__*`. When Claude reports them unavailable, the first step is to run `/chrome` in that same session and read the `Status` line.

Nikolai's line says **Enabled**, so he asks Claude again to use the browser tools. If Claude still doesn't have them, he runs `/permissions` and removes any deny rule on `mcp__claude-in-chrome`. Other `Status` values, such as "Not connected", call for different fixes. If `/chrome` isn't available at all, he checks the prerequisites, which include a direct Anthropic plan (Pro, Max, Ultra, Team, or Enterprise) and a `/login` sign-in.